A developer at a property management company has written one long instruction file that teaches Claude to handle lease PDFs. Most requests only need text pulled out, yet the form-filling material is read every time.

An Agent Skill, a folder whose main file is `SKILL.md`, can solve this with the "high-level guide with references" pattern. `SKILL.md` holds YAML frontmatter and a short quick start, then links to separate files for advanced features:

````markdown
---
name: pdf-processing
description: Extracts text and tables from PDF files, fills forms, and merges documents. Use when working with PDF files or when the user mentions PDFs, forms, or document extraction.
---

# PDF Processing

## Quick start

Extract text with pdfplumber:
```python
import pdfplumber
with pdfplumber.open("file.pdf") as pdf:
    text = pdf.pages[0].extract_text()
```

## Advanced features

**Form filling**: See [FORMS.md](FORMS.md) for complete guide
**API reference**: See [REFERENCE.md](REFERENCE.md) for all methods
**Examples**: See [EXAMPLES.md](EXAMPLES.md) for common patterns
````

Claude loads `FORMS.md`, `REFERENCE.md`, or `EXAMPLES.md` only when needed. Loading on demand like this is called progressive disclosure.